**Q: What does Inscribe's fraud tool actually check, and does anyone besides the bank benefit?**

Inscribe's AI Fraud Analyst, powered by Claude, does four things according to Anthropic's guide "Building effective AI agents." It detects fraud in images and PDFs, verifies applicant details through KYC (know your customer) and KYB (know your business) checks, uncovers risky transactions, and provides auditable risk reports in approximately 90 seconds. As for who else gains, the guide says this enables financial institutions to expand access to people who are creditworthy but underserved. It names thin-file, unbanked and credit-invisible individuals among them.